**Related and unrelated events in the clinical-trial-protocol skill**

For reporting purposes, the clinical-trial-protocol skill in Anthropic's healthcare plugin collapses its five attribution levels into two groups. Adverse events rated Possible, Probable or Definite count as related to the study intervention. Those rated Not Related or Unlikely count as unrelated. The skill also states that serious adverse events (SAEs) that are both unexpected and related require expedited reporting to the FDA.